**Q: Do I have to configure every browser action when I add the browser toolset to a Messages request? There are a lot of them.**

No. In the Claude API beta Messages endpoint (POST `/v1/messages`), the browser toolset `browser_toolset_20260801` is one `tools[]` entry, carrying no `name`, that declares the whole browser tool family. Its `configs` object is optional and sparse. It holds overrides keyed by member name, where a member is one action such as `navigate`, `screenshot` or `left_click`. Every member key is optional and nullable, and a member whose key is absent keeps its defaults. Omitting `configs`, setting it to null and passing `{}` are all equivalent, so these two entries mean the same thing:

```json
{"type": "browser_toolset_20260801"}
```

```json
{"type": "browser_toolset_20260801", "configs": {}}
```

Add keys only for the members you want to change.